**Does my `spawn.sh` need its own loop to watch the Managed Agents work queue?**

No loop is needed. In the spawn-script setup for Claude Managed Agents (beta), where every session gets its own self-hosted sandbox, claiming work is the job of a poller on the host. You start it with the `ant` CLI:

```bash
ant beta:worker poll --on-work ./spawn.sh
```

The poller claims work and invokes your script once per work item. Your script has a narrower task: it launches a sandbox for that one session. Because you write the launch step yourself, the sandbox can run on any platform, for example as a Docker container.